A total of `width * height * 1.5` bytes is the size of raw video data from the Zoom Meeting SDK on Linux. The Y plane accounts for `width * height` bytes, and the U and V planes each add `(width/2) * (height/2)` bytes. The planes are laid out contiguously, without strides. This planar layout is YUV420, also called I420, according to the partner-built Zoom plugin's Linux reference in `anthropics/knowledge-work-plugins`.